Dmitri runs the build infrastructure at a retailer that already has a cloud agreement. He wants automated pull request (PR) review, with the model calls routed through that agreement and the review step living in the pipeline his group maintains.

The fit is the claude-code-action, which runs Claude's PR review in the company's own CI. It is the choice over the managed Code Review service in two cases: when a team needs control of the pipeline, and when it wants API calls routed through its own cloud agreement. Dmitri has both reasons. Where needed, the model calls can go through Amazon Bedrock, Google Cloud's Vertex AI, or Microsoft Foundry.

Had speed of setup been his main concern, the managed Code Review service would be the fastest start, since an Owner of the Claude organization enables it and selects repositories.